**Refactoring log: three revisions of one cache setting in a Go tutoring app**

A tutoring app built on the Claude Go SDK sends Claude Opus 5.6 (`claude-opus-5-6`) a long curriculum as its system prompt, along with several tools. Its prompt caching setup, controlled by the `CacheControl` marker, went through three revisions.

**Revision 1: mark the final system block.** The `System` field holds a slice of `anthropic.TextBlockParam`, which makes caching a per-block setting. The author marked the second of two blocks, and that single marker covered the tools and the system prompt together.

```go
System: []anthropic.TextBlockParam{
    {Text: tutorRules},
    {Text: curriculum, CacheControl: anthropic.NewCacheControlEphemeralParam()},
},
```

`NewCacheControlEphemeralParam()` takes no arguments and uses the default TTL (time to live), which is 5 minutes.

**Revision 2: ask for 1 hour.** Students often worked on a problem for longer than 5 minutes before replying, so the author wanted a longer-lived entry. The 1-hour TTL is written as a struct literal, with a constant that doubles "TTL":

```go
{Text: curriculum, CacheControl: anthropic.CacheControlEphemeralParam{TTL: anthropic.CacheControlEphemeralTTLTTL1h}},
```

**Revision 3: stop picking the block.** A new code path assembled requests from a changing list of blocks, and tracking the last one by hand became tedious. `anthropic.MessageNewParams` has a `CacheControl` field of its own at the top level. Setting it places the marker automatically on the last cacheable block. The author used that field for the new path and kept the explicit system-block marker on the older path, where the goal was specifically to cache tools plus system prompt.